To tell an iOS or macOS app which Claude Console registration to use for App Attest, the developer supplies one value in Swift, shown here as a placeholder:

```swift
.appAttest(clientID: "clid_...")
```

The `.appAttest(clientID:)` option belongs to the beta Claude for Foundation Models Swift package, through which apps reach the Claude API. The value beginning with `clid_` is copied from the **Overview** tab of the app integration, and it is known as the client ID.